Replacing the default git behavior that Claude Code uses to create worktrees is done with a hook, a handler the user defines and Claude Code triggers automatically. The event applies whether the worktree comes from the `--worktree` flag, from `isolation: "worktree"`, or from a background session, and it is named `WorktreeCreate`. Removal of a worktree that such a hook made triggers the companion event `WorktreeRemove`.